A product manager notices that an agent his team is trialing reaches sound decisions but takes several rounds of planning to get there. He asks which model Zendesk picked for the custom agents its customers build, and why. Zendesk chose Claude Sonnet 4.6. The model did "exceedingly well" on pilot tasks like reading PDFs, and in Zendesk's testing it needed fewer steps to reach a decision. Abhinay Kathuria, Director of AI/ML at Zendesk, described the difference: "A competitor model might come to the same conclusion, but it might take four or five planning turns to get there." He added, "Sonnet could handle a lot of those in one shot." These results come from Zendesk's own pilot tasks and tests.